**Where do I check if Claude Science is enabled? And what if it won't let me add it on my work account?**

Go to claude.ai/science, which shows whether Claude Science is on in Claude. Claude Science is the part of Claude that adds tools for scientific research to chats on web, desktop, and mobile, and either you or your organization can be the one who added it. If your work account is on a Team or Enterprise plan and you can't add it, ask an Owner. Installing the old standalone Claude Science desktop app isn't a way around this, since that app has closed.